A release manager wrote a rule against publishing packages, then learned that a developer had approved the blocked command at a prompt. The team uses Code sessions in Claude Desktop on 3P with Auto mode, where a safety classifier blocks actions it judges risky.

The rule was in `soft_deny`. In Claude Desktop 19.39161.1 or later, after the classifier blocks a command in a Code session, Claude Code usually asks the user, who can allow it, even where a `soft_deny` rule blocked it. For what a user shouldn't allow after one block, the rule belongs in `hard_deny`:

```json
{
  "autoModeRules": {
    "hard_deny": [
      "$defaults",
      "Never publish a package"
    ]
  }
}
```

Claude Code doesn't ask about a command that a `hard_deny` rule blocked, except after repeated blocks, when it asks about any blocked call. The `"$defaults"` entry keeps the built-in rules.